A support engineer named Tomás has connected his team's ticket server to Claude Code through the Model Context Protocol (MCP). He wants Claude to see that server's tools from the start, with no lookup in between, and he has been thinking of switching the lookup off for every server.

That lookup is tool search, which is on by default in Claude Code and defers MCP tools until they're discovered on demand. A per-server field fits his goal better. He adds this to the ticket server's configuration entry:

```json
"alwaysLoad": true
```

With it, that server's tools load into context and are visible to Claude without a search step, whatever value the `ENABLE_TOOL_SEARCH` environment variable has. Each upfront tool takes context away from the conversation, so he should keep this to the few tools that Claude needs on every turn.